An associate on a private equity deal team has a seller's document describing a company for sale, access to a folder of supporting files, and an empty workbook. Her partner wants to see how a debt-financed purchase would look. Anthropic's guide "The AI investment firm" covers this under updating and building models in Excel. Deal teams, it says, can ask Claude for leveraged-buyout models, credit models or cap tables (tables of who owns what share of a company), built from confidential information memorandums (CIMs) and data rooms. The associate's seller document is the CIM and her folder is the data room, so she can ask Claude for a leveraged-buyout model built from them. The guide adds that Claude edits workbooks directly and cites the cells behind each answer.